`web_search_requests` and `web_fetch_requests` are the two counters grouped under `server_tool_use` in the Claude Managed Agents `session.usage` event, which reports a session's cumulative usage. The first counts web search requests. The second is informational only and currently always reads 0, because web fetch is not metered. A zero there says nothing about whether the agent fetched any pages during the session.